**Q: My understanding is that every message in a Claude project spawns a new thread. Correct?**

Not quite. In Claude Projects (public beta on Pro, Max, Ultra, Team, and Enterprise plans), Claude decides where each message in the project conversation goes, and a new thread is only one outcome:

- A quick question usually gets an answer right in the conversation.
- New work goes either to a new thread or to a thread already working in that area, and Claude tells you which.
- Several unrelated tasks in one message become separate threads.

So a single message can lead to no new thread, one, or several. Threads are where the tasks get done, and they run in parallel.